A `git` call chained after another command, or tucked into a command substitution, still triggers a Claude Code hook filtered on git. For `npm test && git push`, Claude Code finds the match in the second subcommand, and for `echo $(git log)` it finds it within `$()`; backticks are inspected the same way. Plain `git push` matches by command name. By contrast, `echo $(date)` contains nothing that fits `git *`, so the hook stays idle. The setting responsible is the handler's `if` field:

```json
"if": "Bash(git *)"
```